monday CRM is a Claude marketplace plugin whose skills, according to its listing, all write their results back into monday. The listing puts it this way: "Every skill writes back into monday as a real update, doc, or dashboard." The tasks it names include a ranked deal briefing, a forecast dashboard, a board health audit and deal updates made from meeting notes.